After finishing an oncology project, a clinician-scientist wants to clear the Cancer genomics plugin out of Claude. She still searches PubMed every week, though, and has left the plugin installed for fear of losing that.

She can remove it. In Claude Science, a plugin can bring connectors, which let Claude use an outside service, and some plugins list PubMed, bioRxiv, Clinical Trials (for ClinicalTrials.gov), or ChEMBL. When she removes a Claude Science plugin, she chooses which of its connectors to remove too. Claude can still use the ones she keeps. If the PubMed connector is among those offered for removal, she keeps it, removes any she no longer needs, and Claude can go on using PubMed without the plugin.